**`!scheduled` with a channel argument in Claude Tag**

Claude Tag's `!scheduled` command, which lists routines (Claude's standing jobs), accepts a channel mention or a channel ID after it. With that addition, it lists the routines of the named Slack channel instead of the one you are in:

```text
@Claude !scheduled #other-channel
```

The mention has to be a real one. Pick the channel from Slack's autocomplete as you type, because Claude doesn't accept a channel name that was only typed out as plain text.